**Is there a Claude plugin that helps with SAPUI5 work, or only with OpenUI5?**

There is one that covers both. SAPUI5 MCP Server is a plugin listed in the Claude marketplace, and its listing describes it as an "MCP server for SAPUI5/OpenUI5 development." The listing names three uses for it: creating and validating apps, accessing API docs, and getting development guidelines. A developer on either SAPUI5 or OpenUI5 is therefore within the plugin's stated scope. The marketplace page for SAPUI5 MCP Server carries an "Add to Claude" link, and it also lists the tools that the server provides.